The Mercury plugin for Claude connects a user's Mercury account to Claude, and its tool list covers both accounts and transactions. The account tools are getAccounts, getAccount, getAccountStatements and getCashflowSummary. The transaction tools are listTransactions, getTransactionById and updateTransaction. The plugin's Claude marketplace listing names understanding finances and organizing or categorizing transactions among its purposes.